After a folder-based Claude Cowork project reaches the user's Claude account, its name, description, and instructions are there, Google Drive links included. If the local project was linked to a project in Claude, the place to look for the description and instructions is that linked project. Memory arrives as a copy, and only when the account has memory on. This is the result of Claude Desktop's automatic move of local projects, which applies to Pro, Max, and Ultra plans, and to Team and Enterprise users who have Chat and Cowork unified on.